Anthropic's embeddings guide for Claude Platform uses Voyage AI by MongoDB as its working example: the models it lists and the setup it walks through are Voyage AI's. That focus does not settle the choice of vendor. The same guide tells developers to assess a variety of embeddings vendors and to select whichever fits their specific use case best. Embeddings here means numerical representations of text used to measure semantic similarity.